Warehouse pickers at a wine distributor ask a handheld assistant where bottles are shelved. The developer never wanted an answer from memory, so each request obliged Claude to run the stock-lookup function. When the assistant moved to Claude Fable 5.2 (`claude-fable-5-2`), those requests stopped returning answers and came back as errors.

What the developer had built is forced tool use: setting the `tool_choice` parameter so that Claude must call a tool. Claude Fable 5.2 doesn't accept it. A request whose `tool_choice` is of type `any` gets a 400 error, and so does one of type `tool`, so swapping one type for the other changes nothing.

To run the assistant on Claude Fable 5.2, the developer removes the forced setting from every request. The Thinking and tool choice page in the Claude Platform documentation is where Anthropic covers this restriction.